Before an organization has saved any Claude Desktop Enterprise Admin Console configuration, the Admin API has no document to return. Fetching `https://api.anthropic.com/v1/organizations/desktop_config` at that stage yields `404`. With no `version` to read, the first write uses `0` for `expected_version`, the field that normally holds the version you last read. Rule out key problems too, because a malformed key, an absent `x-api-key` header, or a key from a different organization gives the same code.